**Q: A teammate says we have to build a special landing screen for people who pick "Continue with Claude" when adding our connector. Is that true, or can we skip it?**

You can skip it. When a person chooses to sign in with Claude, your MCP connector's authorization server gets a request with the parameter `idp_hint=claude`. The server is allowed to redirect that person directly to Claude's approval page, which shows your OAuth app's name and the details the app asks for. A dedicated page for these requests is optional.

Your teammate may be thinking of the Claude button on your regular login page, which is required either way. Signing in with Claude is a beta feature, so behavior can change.